A developer at a pet-sitting marketplace is mocking up responses so she can test her Claude Code usage importer offline. Her mock is a bare JSON array, and the importer breaks on the first real call.

The Claude Code Analytics API (`/v1/organizations/usage_report/claude_code`, part of the Admin API) wraps its results in an object with three top-level fields. `data` is the array of usage records, `has_more` says whether a further page exists, and `next_page` carries the cursor for fetching that page. A result that fits on one page closes with these two fields after `data`:

```json
"has_more": false,
"next_page": null
```

Her mock needs the same envelope, and the importer should read records from `data`. Real calls require Admin API credentials, and keys scoped to a single workspace don't work.